**Troubleshooting: a newer Claude web fetch version on Azure-hosted Microsoft Foundry**

*Situation.* Your application gives Claude the web fetch tool, which retrieves webpages and PDFs, using this entry in the Messages API `tools` array:

```json
{"type": "web_fetch_20260318", "name": "web_fetch"}
```

You now want to send the same request to a Microsoft Foundry deployment hosted on Azure.

*Cause of the mismatch.* Azure-hosted Foundry deployments accept a single web fetch version, the basic `web_fetch_20250910`. The features that later versions add are absent there: dynamic filtering (Claude running code to trim fetched content before it enters the context window), response inclusion and cache bypass. Switching models does not help, because the restriction comes from where the deployment is hosted. Web fetch itself is offered for all models on Foundry through the Messages API, under either hosting option.

*Fix 1: stay on Azure and use the basic version.*

```json
{"type": "web_fetch_20250910", "name": "web_fetch"}
```

Without dynamic filtering, you can still set `max_content_tokens` on the tool to guard against large pages consuming too many tokens.

*Fix 2: use a Foundry deployment hosted on Anthropic.* These deployments support every web fetch version through the Messages API, so the original `web_fetch_20260318` entry is valid. Dynamic filtering is available with Claude 4.6 and later models and Claude Mythos Preview.

*If you wanted Managed Agents.* Foundry lists no API for web fetch other than the Messages API. Web fetch through Managed Agents is available, for all models, on the Claude API, Claude Platform on AWS and Claude Models on Google Cloud (Anthropic managed), and each of those also offers it through the Messages API.